**Q: Email-agent demo, claude-agent-sdk-demos. Where do I put a new listener, and where are the types?**

Create a new TypeScript file in `agent/custom_scripts/listeners/`. Every listener (a script that reacts to an event such as an incoming email) gets its own file there. The shared types sit one directory up, in `agent/custom_scripts/types.ts`. The layout in Anthropic's email-agent demo looks like this:

```
agent/custom_scripts/
├── listeners/
│   ├── boss-urgent-watcher.ts
│   ├── daily-summary.ts
│   ├── package-tracking.ts
│   └── auto-archive-newsletters.ts
└── types.ts
```

Because `types.ts` is in the parent directory, a listener file imports from it with a relative path:

```typescript
import type { ListenerConfig, Email, ListenerContext } from "../types";
```